# On-call runbook: yesterday's numbers are missing from a Claude Enterprise Analytics API job

**Alert:** A scheduled job asked the Claude Enterprise Analytics API for yesterday's data and received a 400 error or fewer figures than expected.

**Step 1: Identify the endpoint family.** Engagement and adoption endpoints (user activity, summaries, projects, skills, connectors) serve one snapshot per day. Cost and usage endpoints run on a separate schedule.

**Step 2: For engagement and adoption, read the clock in UTC.** A day's snapshot typically lands by about 13:00–13:30 UTC on the next day. Before then, the newest day you can get is usually 2 days before the current UTC date. A late upstream data pipeline pushes arrival back, and freshness also varies by query.

**Step 3: Read the error body.** When the requested date is not ready, the 400 error names the most recent available day. Compare that day with the one the job requested and retry later. If the job depends on a hard-coded ready time, change it to act on this error.

**Step 4: For cost and usage, allow more time.** Figures usually show up within 4 hours of the usage, but the delay might reach 24 hours. A total that differs from an earlier pull is not necessarily a fault, because values can change later and no fixed date makes a month final.

**Step 5: Check the lower bound.** A misconfigured job might be reaching back into 2025. The API has data only for January 1, 2026 and later.

**Escalate when** engagement data is still absent well past the typical 1-day lag. That pattern usually points to a data pipeline failure on Anthropic's side. Contact support if the gap persists.